**What exactly does vsql-extension-builder produce, and how structured is the process?**

The vsql-extension-builder skill, part of the VillageSQL Skills plugin in the Claude marketplace, produces extensions for VillageSQL, which is MySQL with extensions. Those extensions take the form of custom SQL functions or custom types. According to its marketplace listing, the skill builds them end-to-end and to production quality, following a structured workflow of 7 phases that is driven by personas, meaning specialized roles that each own distinct phases. The listing points to it for users who want to create, scaffold, test or port a VillageSQL extension.